**Q: Suppose I have the Research Desk analyze NVDA today and come back another day. Does it remember anything, and where is that kept?**

It remembers through a Claude Managed Agents memory store. In the Research Desk workshop (anthropics/cwc-workshops), that store is shared by every session and persists across runs. It holds two kinds of content:

- per-company notes under `/companies/<TICKER>/…`
- memos under `/memos/…`

Each filing analyst writes what it learned into the store. When you ask a question, the head of research agent reads this desk memory and dispatches analysts where it needs fresh work. The web console includes a memory browser, and the chat with the head persists across visits as well.